Allowing 2 seconds to connect, 10 to write and 5 to read calls for more than the plain float that the Anthropic Python SDK's `timeout` argument also takes. The Claude API client needs an `anthropic.Timeout` object for that. One trap applies from version 1.0 onward: the class comes from `httpx2`, so passing the `httpx` package's `httpx.Timeout` leads to rejection or to a failure when the request is made.

```python
import anthropic

limits = anthropic.Timeout(60.0, read=5.0, write=10.0, connect=2.0)
client = anthropic.Anthropic(timeout=limits)
```